An analyst tool for a real-estate firm sends an agent to gather background on properties. It is built on Claude Managed Agents. Most runs are cheap, but the monthly report shows a handful that cost far more than the rest, and the developer has been watching a dashboard to stop them by hand.

For agent loops with a few very costly runs, Claude Platform offers two controls to set together: a Claude Managed Agents session budget and a workspace spend limit.

The session budget addresses the individual expensive session. Its amount is given in cents, so "500" means $5. A session budget belongs to the levers that exchange cost for intelligence, so the developer should check the quality of the property reports after setting one. The workspace spend limit is the backstop behind every cost lever, covering both those that trade quality and those that do not.